**Chat's alive, `deleted_at` isn't populated, yet a generated file from it returns 404 in the Compliance API. How do I verify the ID?**

Call Get chat messages for that chat and read two arrays on the returned messages: `generated_files` for tool-generated files and `artifacts` for artifacts. Check your `claude_gen_file_...` or `claude_artifact_version_...` ID against them.

When a file no longer appears there, it might have been deleted on its own, without the chat being removed. This check is meant for chats that aren't deleted. If `deleted_at` is populated or a `claude_chat_deleted` activity names the chat, the content is gone and the ID can be dropped.